For a meeting bot, or for extracting media from Zoom in real time, the recommended starting point is RTMS, with the Meeting SDK joining it when the job needs it. That guidance is one row in the decision framework of choose-zoom-approach, the skill for selecting a Zoom architecture in the partner-built Zoom plugin in Anthropic's knowledge-work-plugins GitHub repository.